**I'd like to help with Code of Conduct reporting or newcomer onboarding in the Model Context Protocol community. Does someone already own those efforts?**

The charter of the MCP Governance Working Group names no owner for either one. It lists both as work items in Planning status, with the champion marked TBD (to be determined). Formalising the Code of Conduct reporting and handling path has a target date of 2027-03-31, and the onboarding and mentorship culture doc is targeted for 2027-04-30. Note that the Code of Conduct item concerns formalising the path. Handling individual Code of Conduct incidents is out of scope for the Governance Working Group and happens elsewhere. Open questions for the group go to its Discord channel, `#governance-wg`.